**Keeping Go and Python error logic in sync**

*Our Python service branches on `e.type`, and I'm writing its Go sibling against the Claude API. I'd like matching case labels. Possible, or am I stuck with integers?*

You can match them. Once `errors.As` has unwrapped the `*anthropic.Error`, Go gives you two things to branch on: the numeric `apierr.StatusCode`, and the error type name from the `.Type()` method, which is Go's counterpart to Python's `.type` property.

```go
var apierr *anthropic.Error
if errors.As(err, &apierr) {
    switch apierr.Type() {
    case "rate_limit_error":
        // rate limiting
    case "overloaded_error":
        // overload
    }
}
```

The status-based version of this switch would use `apierr.StatusCode` with cases 429 and 529. Either way, add an `else` for transport-level errors, which aren't `*anthropic.Error`.